The Finance group of Anthropic's Small Business plugin for Claude holds 12 skills: ap-processor, cash-flow-snapshot, close-month, invoice-chase, month-end-prep, pay-the-bills, payroll-prep, plan-payroll, report-builder, report-pack, tax-prep and tax-season-organizer. The README's example requests about money and cash include "Can I make payroll?", "Cash forecast", "Close the books" and "1099s".